**Coming from `ToolParam` maps in Go: where does the schema live with the tool runner?**

It lives on your input struct. The beta tool runner in Anthropic's Go SDK generates a tool's schema automatically from `jsonschema` struct tags:

```go
type GetWeatherInput struct {
    City string `json:"city" jsonschema:"required,description=The city name"`
}
```

This tag marks `city` as required and gives Claude its description. Create the tool with `toolrunner.NewBetaToolFromJSONSchema`, passing a name, a description and a handler function whose input parameter has the type `GetWeatherInput`. The map you're used to, the `Properties` inside `ToolParam.InputSchema`, belongs to the manual loop, where no struct tags are needed.